At a university astronomy lab, an agent runs on the department's own machines. A graduate student opens the Claude Console to have it go through telescope logs each dawn, but the form gives her no way to add the memory store she set up for it.

The combination is supported, and only the form lacks it. A scheduled deployment in Claude Managed Agents (beta) starts sessions on a cron schedule, and one that targets a self-hosted environment can attach memory stores. The Claude Console deployment form does not currently offer memory stores for self-hosted environments, so she attaches hers through the API or the SDK.

Other resources are a different case. A self-hosted deployment cannot attach `file` or `github_repository` resources, because both of those require a cloud environment.